**Which policy did my toolset end up with?**

The answer is in the response that Claude Managed Agents on Amazon Bedrock (beta) returns when you create an agent or update it. Find the toolset there and read `default_config.permission_policy` (C# and Go: `DefaultConfig.PermissionPolicy`; Java and PHP: `defaultConfig.permissionPolicy`). This check matters when you set no policy and a default was applied. It also applies to agents made in the Amazon Bedrock console, which chooses values of its own, so read those back as well.